**Q: I set a seat tier to 0 for one of our organizations in Claude for government, but its owners tell me they can still see the tier. Did my change not save?**

Seeing the tier doesn't mean the save failed. Setting an allocation to 0 on the **Seats** page of the tenant admin portal doesn't hide the tier from the organization's owners. It remains visible to them, listed among the tiers on which the organization has no seats. What changes is their ability to use it: an organization can place people on a tier from the billing account's pool only while it holds seats on that tier, so at 0 the owners can't put anyone on it.